**Which request options are off limits in Claude's Message Batches API? My real-time calls stream, send images, define tools and use caching.**

Three of those four carry over. Most Messages API features work in a batch, including vision, tools and caching. Streaming is the one to drop. A request inside a batch can't set any of these:

- `stream`
- `speed`
- `fallbacks`
- `max_tokens: 0`

Tools come with one exception: async tools aren't allowed in a batch, which covers the wait tool and the `status` field on a `tool_result`. Review your shared request-building code for those items before you submit to `POST /v1/messages/batches`. Your image inputs, ordinary tool definitions and caching setup can remain in the batch requests.